Someone who puts today's report where the previous version lived needs to see quickly what changed. The Claude for Manufacturing plugin supports this by producing, in the conversation, an artifact that repeats the last version's sections in identical order and replaces it. Placing it is the user's job, never the plugin's. This form serves Sales and Supply Chain, and it also covers Operations or Quality on any run where the live dashboard could not be published. The plugin calls it an offered page.